The containers are running on a desk at a freight brokerage, and the developer wants Claude to call her private server without writing client code yet. MCP tunnels, in research preview on Claude Platform, can be exercised from a session in the Claude Console.

1. Open the Sessions page at `platform.claude.com/sessions` and click **Create session**.
2. In the **Agent** dropdown, choose **Create new agent** and name the agent. The quickstart keeps the prefilled model.
3. Under **MCP servers**, click **MCP server** and select the tunnel.
4. Fill in **Subdomain** and **Path**. For the quickstart's sample server these are `echo` and `mcp`.
5. Select an environment.
6. Click **Create session**.

The values in step 4 correspond to the sample's address, `https://echo.<your-tunnel-domain>/mcp`, where `echo` is the route name in the tunnel proxy's config.